A team running a patent research agent turned on a beta option that lets one Claude turn stretch over several requests. Their old code for continuing an interrupted web search session, which just resent Claude's partial content, now sometimes gets a 400 error.

The option is Resumable Messages, a beta feature of the Claude Messages API, and it changes how a paused turn is continued. A response with `stop_reason: "pause_turn"` still means that the server-side loop running server tools, such as web search, reached its iteration limit. When the request enables Resumable Messages, however, the turn is continued with the response's resumption token. A continuation request that enables Resumable Messages and carries no token can return a 400 error, which matches the team's symptom.

The fix is to have the agent take the resumption token from the paused response and continue with it.